**Briefing: application status for Claude Startups**

**Subject.** Claude Startups is the program that Anthropic runs for early-stage founders building on Claude. It gives members offers, tools, and events to help run their business using Claude.

**Status.** According to the Claude Startups program page, the current cohort is full and Anthropic is not accepting new applications right now. Anthropic's explanation is that interest in the program was far higher than it expected.

**Effect on applicants who were in review.** Applications still under review when the cohort filled did not move forward. Anthropic says it emailed everyone affected. It had no space for more members in this cohort, and it encouraged those founders to apply when applications open for the next one.

**Effect on current members.** The program is continuing for them. Their membership includes offers on AI-native tools through the Claude Startup Stack, which is a collection of offers from companies building on Claude. It also includes group sessions with Anthropic's Applied AI team every other week, along with invites to Claude Startup events, hackathons, and community meetups.

**Effect on founders who have not applied.** Anthropic directs them to the Claude Startup newsletter, where subscribers hear when applications open for the next cohort. The newsletter also carries founder stories, playbooks, and product news for startups building on Claude.